Results from listing a memory store's versions on Amazon Bedrock arrive one page at a time. With status 200, the beta List Memory Versions endpoint of the Claude API returns a JSON object that holds the current page's memory versions and a marker for continuing. The versions are in the array named `data`. The marker is an opaque string that begins with `page_`, or `null` on the last page, and a client passes it back in the `page` query parameter. That marker is the `next_page` field.